# Design note: keep Claude JSON output schemas stable

**Context.** Our service uses JSON outputs, the structured outputs feature that constrains a response to a JSON schema, on the Claude API. One proposal builds the schema per request and writes the customer's name into a `description` field.

**How compilation works.** Before Claude runs, the API compiles the JSON output schema, and a large schema can add latency at this step. Any edit to the schema triggers compilation, and a changed `description` counts as an edit. An unchanged schema can also be compiled again, so stability does not guarantee the step is skipped.

**Risk.** Per-customer descriptions would turn one schema into many. Sending many different schemas is a way for an organization to use up its share of compile time. On the Claude API the result is a 429 `rate_limit_error` with the code `schema_compilation_rate_limit_exceeded`. Schemas that were compiled previously can then fail the same way, so our fixed-schema requests would be exposed too. The available responses are to retry later or to send fewer distinct schemas.

**Decision.** We use a small fixed set of schemas and leave customer-specific text out of them. The client retries later on the 429, and also on a 529 `overloaded_error`, which can arrive ahead of Claude's run while the API is occupied with compiling schemas.

**Limit of this decision.** A single schema does not remove these errors. They are likelier on Amazon Bedrock or Claude Models on Google Cloud (Google managed), for organizations with HIPAA readiness enabled, and in workspaces with a customer-managed encryption key. Traffic of those kinds should be sent more slowly.